A retail chain's analyst asks for the cloud sessions that were active between last Monday and last Friday. The developer adds a start time and an end time for recent activity to the request and leaves the sort order alone. The request is rejected.

Two rules of the Claude Compliance API remote session list, `GET /v1/compliance/apps/sessions/remote`, are at work. First, any `updated_at` filter needs `order_by=updated_at`. Without it, the response is a 400 `invalid_request_error`:

```text
updated_at filters require order_by=updated_at, which takes updated_at.gte and updated_at.gt.
```

Second, only lower bounds exist. The upper bounds `updated_at.lt` and `updated_at.lte` are not available on this endpoint, so the Friday cutoff cannot be expressed as an `updated_at` filter. A valid request sets `order_by=updated_at`, supplies Monday's timestamp in `updated_at.gte` (within the last 30 days), and carries no other filter apart from `organization_ids[]`.